Freight brokers know that a load board re-sorts itself every few seconds. A developer building a booking agent for a trucking company has a dispatcher approve each "Book" click, and asks whether the row the dispatcher approved is guaranteed to be the row that gets clicked.

With the browser toolset in Anthropic's SDKs (beta), it is not. The toolset learns about the browser from a state report that the developer provides, through the `_browser_state` method in Python or the `browserState` option in TypeScript. An approval given through the `confirm` callable rests on the most recent report. The page can move on after that report is made, and the SDK does not look at the page again before the call runs. On a board that refreshes while the dispatcher is deciding, the approved click can meet different content.